**My audit prompt for our Claude eval only asks "is the reference answer correct?" for each case. That covers it, right?**

That covers one of seven flags. A per-case auditor, meaning a model call that reviews one eval case, should answer yes or no on each of these, adding a one-line reason for every yes:

- `gold_suspect`: the reference looks wrong, incomplete or arguable.
- `ambiguous`: two careful experts could reasonably disagree on the answer.
- `answerable_from_memory`: a well-read model could answer without doing the intended work.
- `grader_too_strict`: clearly correct answers would be rejected.
- `grader_too_lenient`: clearly wrong answers would be accepted.
- `trivially_cheatable`: a shortcut satisfies the grader without solving the task.
- `other`: anything else that makes the case's result misleading.

Your current question corresponds to `gold_suspect` alone.